**I'm setting up the list of approved GitHub accounts for our Claude organization. Are the ones we've already linked on it automatically?**

No, you have to allow them explicitly. On a Team or Enterprise plan, an Owner opens the GitHub section of **Organization settings > Git providers** in a browser and clicks **Choose organizations**. Select the organizations you approve in the table, already-linked ones included, and click **Allow**.

For a personal account, or an organization missing from the table, click **Allow by name** and type the GitHub username or organization name. You may be prompted to connect your own GitHub account first, and doing so from that prompt links no accounts. Then turn on **Only allowed accounts can be linked** above the table.